**Help desk reply: "Our export doesn't show the path I edited"**

*Request.* "I changed a path prefix on one of our Claude Tag Bundle credentials. Our Activity Feed export has a `ccr_agent_proxy_rule_updated` event for it, but I can't find the old or new path. Is the export dropping a column?"

*Reply.* The export is complete. The path text was never in the event. Here is how Claude Tag (API in beta, Claude Enterprise organizations only) records this edit.

The hosts and paths that get a Bundle credential count as a proxy rule, just as a domain entry does. A change to `path_prefixes` alone records only `ccr_agent_proxy_rule_updated`, which is why you see no `ccr_agent_proxy_credential_updated` event beside it.

A credential's rule events carry the same fields as a domain entry's: `hosts`, `ports`, `methods`, `hosts_truncated`, `ports_truncated`, `path_pattern_count` and `action`. None of these holds path text. The closest is `path_pattern_count`, which is only the number of path patterns. Placing today's event next to the previous one with the same `rule_id` won't reveal a reworded prefix or pattern either.

To see what is stored now:

1. For an ordinary Bundle credential, read the credential.
2. For a domain entry, read the domain entry.
3. For a read-only credential, open claude.ai. Its paths are shown only there, so neither a read of the credential nor the feed will give them to you.

Each of these gives the current text. The feed can't supply the earlier wording, so note a path before editing it if you want a record of the old value.